Every later eval run in a Claude cost-reduction search has one number to beat: the cost of the last configuration that met the required quality and was promoted. Configurations here are grid cells, each made of a single model tier at a single effort level. An untested cell whose projected cost does not fall below that number is not run. The promoted cell is called the incumbent, and the number that it sets is written c*.